`noop` and `stop` are the two Boolean fields of Claude Code's `ScheduleWakeup` tool, which fires a prompt once after a delay and backs the self-paced `/loop` command. With `noop: true`, the call reports a wake-up in which nothing changed. With `stop: true`, the call cancels the wakeup that is pending and brings any self-paced `/loop` to an end. The `stop` field requires Claude Code v2.1.202 or later. Both fields appear in the TypeScript Agent SDK's `ScheduleWakeupInput` type.